**Which access does a lookup-only session need?**

Many sessions may share one store of reference material, such as domain knowledge, and never contribute to it. When few sessions can write, the origin of new entries in a Claude Managed Agents memory store (beta) is simpler to identify. For that reason, lookup-only sessions should go without `read_write` access, which is best reserved for the sessions that actually add memories.